**There's a leftover `tunnel-setup` Secret from my first try at installing a Claude Enterprise MCP tunnel with Helm. How do I put the new setup token in?**

Delete the old copy and then create the Secret again, pasting the token at the prompt. The `--ignore-not-found` flag means that the same commands work when no earlier copy exists. Run them in bash or zsh:

```bash
kubectl -n mcp-tunnel delete secret tunnel-setup --ignore-not-found
(
  printf 'Setup token: '; read -rs TOKEN; echo
  [ -n "$TOKEN" ] && printf %s "$TOKEN" |
    kubectl -n mcp-tunnel create secret generic tunnel-setup \
      --from-file=setup-token=/dev/stdin
)
```

The token reaches `kubectl` through standard input and is stored under the key `setup-token`. An empty entry creates nothing. On success, `kubectl` prints `secret/tunnel-setup created`. If you gave the install another name, use that name as the namespace in place of `mcp-tunnel`.